A library-renewal helper sends Claude the raw HTML of each account page. The markup is noisy, and it can carry hidden text the patron never sees.

The `read_page` member of Claude's browser use tool (`browser_toolset_20260801`) is the better fit. It returns the page's accessibility tree as text, with each element tagged by a reference such as `[ref_2]` that later calls can target. The optional `filter` sets how much comes back. Leaving it out returns every visible element. `"interactive"` narrows the result to visible interactive elements. `"all"` adds elements outside the viewport.

To locate the renew buttons on screen, the input is:

```json
{ "filter": "interactive" }
```

Loans listed below the fold call for `"all"`. Your application produces this output from its own browser and should build it from what the page renders, not from raw DOM source. The tool isn't currently available in Claude Managed Agents.